Catching issues early and spotting trends call for different schedules in a retail AI pilot: weekly tracking of success metrics serves the first purpose, and a monthly review serves the second. Any change of approach should then follow from the data instead of from assumptions. This cadence is the one recommended in Anthropic's Enterprise AI Transformation Guide for Retail, which credits it with creating accountability and building confidence in AI initiatives.